**How far does a Google Cloud worker's permission reach?**

Every workspace in the project is in reach once a self-hosted worker holds the role it needs on Claude Models on Google Cloud (Anthropic managed). Two roles let that worker serve a Claude Managed Agents (beta) environment. The broader one, `roles/claude.admin`, also opens organization-level access. The one that meets the requirement without that addition, assigned on the project, is `roles/claude.user`.